On Tuesday morning Marcus, a freelance web developer, upgraded his subscription on claude.ai so that he could use Opus. He went back to the Claude Code session that had been open since Monday, picked Opus, and still saw `Claude Opus is not available with the Claude Pro plan`.

Claude Code stores a login token when a user signs in, and that token reflects the plan at the moment of sign-in. An upgrade made later on claude.ai does not reach an existing session until the user authenticates again. Marcus runs these two commands in order:

```text
/logout
/login
```

Had he been working in a session run by the Claude Desktop app, the same error would have told him to `sign out and sign in again` instead of naming the two commands.